Tomasz is reviewing how a client library reports failures before his team adopts it. He opens the Anthropic SDK for TypeScript and finds the errors tied to HTTP responses, but he cannot see where the more specific ones are defined.

The SDK keeps them in two places. The error class for an HTTP status is in `src/core/error.ts`. Where the API spec declares error codes, which name a specific failure, each code has a class that extends its status class. That class sits in the resource file that has its details type, not in `src/core/error.ts`.

So Tomasz reads `src/core/error.ts` for the status classes and then the relevant resource file for a code's class. The repository's CLAUDE.md adds that the error for a status or a code is generated from the spec, so contributors don't hand-write one; a new one is a spec change.